Each new building contract at an elevator maintenance firm gets its own crew, and the developer wants a matching set of people in Claude Enterprise (claude.ai) to appear, take a new name and disappear along with the contract. He scans the Admin API paths for one called plain "groups" and finds none.

The resource is there under the path name `rbac_groups`:

```
POST   /v1/organizations/rbac_groups                  create a group
POST   /v1/organizations/rbac_groups/{rbac_group_id}  rename it
DELETE /v1/organizations/rbac_groups/{rbac_group_id}  delete it
```

Both creating and renaming use `POST`. The difference is the target: the collection for a new group, a specific `rbac_group_id` for a rename. All three calls need an Enterprise Admin API key with the `write:rbac_groups` scope.

The firm's organization type matters here. Group endpoints exist only for Claude Enterprise, and a Claude Console (Claude Platform) organization has no access to them.